**Unpublished, multi-address or Community: all fall short**

Consider three connectors whose developers want the beta **Continue with Claude** sign-up. The first has a listing that isn't published yet. The second lists two server addresses. The third has a Community listing. None of them is eligible as it stands. What signing up with Claude from a connector calls for is a published listing with a single server address, of the Verified kind.